For an electronics comparison site, a Java developer wants Claude to pull specifications out of product descriptions. He models them as a dictionary, and the class fails validation:

```java
static class Laptop {
    public String name;
    public Map<String, String> specs;
}
```

He is using structured outputs, where the Claude Java SDK builds a JSON schema from a Java class. A field whose type is `Map` turns into a schema object with an empty `"properties"` field. Since each class must define at least one property, that empty result triggers a validation error, even though `specs` is `public`.

If the specifications he needs are known in advance, a nested class with named `public` fields supplies real properties and yields nested JSON:

```java
static class Specs {
    public String processor;
    public int memoryGb;
}

static class Laptop {
    public String name;
    public Specs specs;
}
```